After connecting an MCP server to a travel agency's itinerary agent, a developer sees runs sit paused with no prompt on screen. His loop answers only requests for the agency's own functions.

Claude Managed Agents reports those requests as `agent.custom_tool_use`, while built-in tools arrive as `agent.tool_use` and MCP tools as `agent.mcp_tool_use`. A loop that handles only the first type doesn't cover the other two. They need an `ask` branch: when `evaluated_permission === "ask"`, the call is paused for a decision, and the client sends `user.tool_confirmation`. He adds these cases to the `switch` in his TypeScript SDK loop and writes `approve` himself:

```typescript
case "agent.tool_use":
case "agent.mcp_tool_use":
  if (event.evaluated_permission === "ask") {
    await client.beta.sessions.events.send(session.id, {
      events: [{
        type: "user.tool_confirmation",
        tool_use_id: event.id,
        result: (await approve(event)) ? "allow" : "deny",
      }],
    });
  }
  break;
```

An unattended run answers `deny`, and `approve` never allows every paused call.